Dana, a bookkeeper, has a Friday job in Claude Desktop that tidies up a folder of invoices. After her company migrated from a cloud provider to Claude Enterprise, the job shifted to the cloud, and she wondered whether her whole invoice folder had been uploaded along with it.

It wasn't. When Claude Desktop moves a scheduled task in the Claude tab to the Claude Enterprise cloud, what leaves the computer is the task's settings, such as its name, prompt, model and schedule, plus the paths of any folders and files the task uses. The files themselves are not part of the move. A paused copy of the task remains on Dana's computer, which explains why she may still see it there. Later runs are a different matter: the contents of files that a run reads do go to Anthropic.